**Can I fetch the deltas I missed?**

*I assumed a Claude Managed Agents stream resumes where it left off, so after reconnecting I'd get the incremental text chunks I missed. Which parameter asks for the replay?*

No such parameter exists. In Managed Agents (beta), event deltas are the incremental text previews you enable with the `event_deltas[]` query parameter, and they go only to the connection that opted in, only while that connection stays open. Reconnecting does not replay them, and you cannot re-request the ones you missed. The rule is the same for the session-level stream (`GET /v1/sessions/{session_id}/events/stream`) and for every session thread stream (`GET /v1/sessions/{session_id}/threads/{thread_id}/stream`). What you can rely on is the buffered `agent.message`, which is the authoritative record of the response text.